The head of online sales at a cosmetics shop has been asked in a planning meeting how the store will prepare for AI assistants that help people shop. She needs a starting point and wants to know which assistants a vendor has in mind.

One vendor that names them is Botify. The Claude marketplace listing for Botify MCP, the plugin that brings Botify search data into Claude, says that users can "get ready for shopping agents like Meta Muse, Grok Bot, ChatGPT Dots and Claude Duet." The word "like" marks these four as examples of shopping agents. The claim is the listing's own, and it appears in the same sentence as checking which pages AI bots reach with a crawler, log files and Google Search Console data.

She can add the plugin through "Add to Claude" at https://claude.com/marketplace/plugins/botify-mcp.